The support department at an online furniture seller has one agent who builds AI shortcuts in her spare time. Her manager wants to turn that energy into something the whole department benefits from.

DoorDash was building a role for people like her. In the Office Hours with Boris Cherny interview, co-founder and CTO Andy Fang said the company was identifying internal "AI champions" within each domain, such as sales, marketing, operations and support. Champions are drawn from people who crop up organically and become prolific with the tools. Each is first named champion for the domain, then asked what its big pain points are, since, as Fang admitted, "I don't know." The champion then either streamlines the workflow using agents or makes it easier for coworkers to work efficiently through a shared set of skills. The manager could name the agent champion and give her those same questions.